# How to move web search and web fetch from the Messages API to Claude Managed Agents

The Messages API offers web search and web fetch as server tools. Claude Managed Agents offers `web_search` and `web_fetch` inside `agent_toolset_20260401`. Both use the field names `allowed_domains` and `blocked_domains`, but several details change.

1. **Move the settings onto the agent.** With the Messages API they travel with each request. In Managed Agents you set them once on the agent, in each tool's `configs` entry.
2. **Trim long lists.** Managed Agents caps each list at 64 entries.
3. **Strip paths from fetch domains.** `example.com/blog` is invalid for `web_fetch`, so use `example.com`. For `web_search` the path form is accepted if it avoids spaces, `?`, `#` and `$ , | ^ !`. Prefer the hostname alone there too, as the provider applies URL-pattern matching to a path suffix.
4. **Drop three options.** `max_uses`, `citations` and `cache_control` do not exist on the Managed Agents web tools.
5. **Omit unused lists.** Leave the field out or send `null` for an unrestricted tool, since `[]` is rejected.

A migrated configuration in JSON:

```json
{
  "type": "agent_toolset_20260401",
  "default_config": { "permission_policy": { "type": "auto" } },
  "configs": [
    {
      "type": "web_search",
      "name": "web_search",
      "enabled": true,
      "allowed_domains": ["docs.example.com", "arxiv.org"]
    },
    {
      "type": "web_fetch",
      "name": "web_fetch",
      "enabled": true,
      "allowed_domains": ["docs.example.com", "arxiv.org"]
    }
  ]
}
```

Each tool keeps its own list, which is why the hosts appear twice. If the agent's sessions use outcomes, note that enabling these tools does not extend to the outcome grader, which has no web search or fetch access.